The `description` line in the frontmatter of a skill's `SKILL.md` file is what Claude uses to decide when to load that skill from a plugin. A skill tells Claude when and how to do a task. Because the line drives the loading decision, it should be written as the situations a user would be in. An expense-filing skill in a Claude plugin names receipts, reimbursements, and approvals:

```markdown
---
name: file-expense
description: File an expense report. Use when the user mentions a receipt, reimbursement, or expense, or asks to submit spending for approval.
---
```